Scheduled tasks that run in the cloud reach Anthropic's Compliance API differently for Cowork and for Claude Code. Cowork runs appear as remote (cloud) sessions with the same owner as the task, and `scheduled_task_id` identifies the task whose run started the session. Each Claude Code run is a Claude Code cloud session, so the session endpoints usually don't return it. They can return a run that belongs to a project in the new projects experience (beta coverage), where the `project_ids[]` filter is relevant.